A trip-planning agent built on Claude searches trains, then hotels, then revises the plan when the traveler replies. To preserve the logic behind each choice, its developer asks Claude to write notes to itself and pastes those notes into every later prompt.

Thinking on Claude Platform addresses this need. Thinking is the reasoning Claude does before it answers. An agent that uses it can reason between one tool call and the next, and can carry its reasoning from turn to turn.

The reasoning travels through thinking blocks, which arrive in Claude's responses. During a tool loop, the application must store these blocks and send them back. On other turns, returning them is recommended, because the models that keep earlier blocks use that reasoning. Anthropic's example "Build an agent that thinks across tool calls" shows the pattern with a small inventory agent.